`task-budgets-2026-03-13` switches on task budgets in the Messages API, and no other beta header is required for them. A task budget is an advisory token total for a full agentic loop, covering thinking, tool calls, tool results and output. The header is needed because the feature remains in beta and works with select models only. The Python SDK takes it in `betas`:

```python
import anthropic

client = anthropic.Anthropic()

with client.beta.messages.stream(
    model="claude-sonnet-5-5",
    max_tokens=128000,
    output_config={"task_budget": {"type": "tokens", "total": 50000}},
    messages=[{"role": "user", "content": "Audit the test suite and list coverage gaps."}],
    betas=["task-budgets-2026-03-13"],
) as stream:
    response = stream.get_final_message()
```